**Hand-written loop or delegated loop?**

Two features sit on Tomás's board at a logistics startup. One is a quick shipping-quote helper where he wants to govern every step himself. The other reorganizes years of delivery records, could take hours, writes files along the way, and must pick up again if the network blips. He wonders whether one design should serve both.

On Claude Platform, these call for different shapes. The quote helper fits a manual agent loop: Tomás writes the while loop, switches on the stop reason, and executes tools himself, which gives him full control.

The records job fits a managed agent, an agent loop that runs on Anthropic's infrastructure instead of his server. Managed agents are the choice when a loop would run for minutes or hours, use many tools, keep state, write files, or need to resume after a network hiccup.